Development infrastructure was one of the categories that gained partner listings in Claude Marketplace when Anthropic announced an expansion on November 4, 2026. The new names in that category included Datadog and Netlify. Teams browse Claude Marketplace to find partner agents and products for Claude, and the same announcement added listings for security, marketing and creative, and productivity work.